**Our backend is Go, our tooling is Java, and ops uses the `ant` CLI. If we upgrade to the October 2026 releases, does the Claude API version we send change?**

Yes, by default. On October 21, 2026, Anthropic released API version `2026-10-21` together with client releases that send it by default. For your stack, those are Go SDK 2.0.0, Java SDK 3.0.0, and `ant` CLI 2.0.0.

The other languages got matching releases that day, each with its own version number:

- Python SDK 2.0.0
- TypeScript SDK 1.0.0
- C# SDK 13.0.0
- PHP SDK 1.0.0
- Ruby SDK 2.0.0

Anthropic's guide "Migrating to API version 2026-10-21" shows how to upgrade. These releases also carried breaking changes that are independent of the API version.